**Telling the Claude API which workspace a request is for**

When an API key is scoped to the organization, the workspace is named in a request header, `anthropic-workspace-id`, whose value looks like `wrkspc_...`. The `ant` CLI fills that header in from the `ANTHROPIC_WORKSPACE_ID` environment variable or, with the same effect, from the global `--workspace-id` flag.

```bash
ant models list --workspace-id wrkspc_...
```

On an Admin API command the flag name means something else, namely the workspace being managed.